# Troubleshooting `AskUserQuestion` in the Claude Agent SDK

`AskUserQuestion` is the tool Claude calls to ask a user clarifying multiple-choice questions. An application built on the Claude Agent SDK handles it in the `canUseTool` callback (`can_use_tool` in Python). These entries cover behavior that looks like a bug.

**Symptom: no clarifying questions come from a subagent.**
Subagents spawned via the Agent tool cannot currently use `AskUserQuestion`. Your callback is not at fault, and the design should not depend on such a subagent asking the user through this tool.

**Symptom: a call never holds more than four questions, or a question never lists more than four choices.**
Those are the tool's limits. One call supports 1-4 questions, and each question has 2-4 options. To let a user go outside the listed options, add an "Other" choice in your UI and send the typed text as the answer value, not the word "Other".

**Symptom: the data you need does not fit multiple choice.**
Forms, wizards and multi-step workflows exceed what `AskUserQuestion` offers. Build a custom tool, meaning a tool tailored to your application, to collect that structured input.

**Symptom: the TypeScript handler returns only the answers.**
The `questions` array is required for tool processing, so `updatedInput` has to contain it next to `answers`. The first result below is incomplete and the second is correct:

```typescript
// Incomplete
return { behavior: "allow", updatedInput: { answers } };

// Correct PermissionResult
return {
  behavior: "allow",
  updatedInput: { questions: input.questions, answers }
};
```

Here `input` is the tool input that the callback received, and `answers` maps each question's text to the user's selection.